A first test of the Claude API from a C# console project can be a single geography question. The program imports `Anthropic.Models.Messages`, fills in the model ID for Claude Opus 5.6, a `MaxTokens` value and a one-item message list, then awaits the reply. Here `client` is an `AnthropicClient` from Anthropic's SDK. The request object is a `MessageCreateParams`, and the method that sends it is `client.Messages.Create`.

```csharp
using Anthropic.Models.Messages;

var parameters = new MessageCreateParams
{
    Model = "claude-opus-5-6",
    MaxTokens = 16000,
    Messages = [new UserMessageParam { Content = "What is the capital of France?" }]
};
var response = await client.Messages.Create(parameters);
```